**Which process ID goes into the terminate call?**

To end a transaction that holds up a self-hosted Claude Managed Agents migration, you need its `pid` for this statement, which costs the transaction all of its uncommitted work:

```sql
SELECT pg_terminate_backend(<pid>);
```

Look first at the migration log line that reports the wait for a lock, and take the number from there. A line can come without one. Then find the row of the waiting migration in `pg_stat_activity` and obtain the blocker's ID by calling `pg_blocking_pids(pid)` on that row.